**Q: On Microsoft Foundry, do I send my key as `Authorization: Bearer` when downloading a file from Claude's Files API?**

Put it in an `api-key` header instead. The bearer form is what the api.anthropic.com request uses; the Microsoft Foundry request for Download File (beta Files API) looks like this:

```bash
curl https://$ANTHROPIC_FOUNDRY_RESOURCE.services.ai.azure.com/anthropic/v1/files/$FILE_ID/content \
    -H 'anthropic-version: 2026-10-21' \
    -H "api-key: $ANTHROPIC_FOUNDRY_API_KEY"
```

The hostname starts with your Foundry resource name, held here in `$ANTHROPIC_FOUNDRY_RESOURCE`. The path begins with `/anthropic`, followed by `/v1/files/{file_id}/content`, where `$FILE_ID` supplies the ID of the File. The header value is the key alone, taken from `$ANTHROPIC_FOUNDRY_API_KEY`.